`mongodb` is one of the skills in the MongoDB Atlas (Managed MCP) plugin for Claude. Its description calls it the "Official skill for MongoDB and Atlas." It is meant to be used before a database or tech stack has been chosen. The cases it names include starting an app or service and adding storage to an app or service that already exists.